# Comparison: Matching Repositories in Zoom's Meeting SDK and Video SDK

Zoom publishes official sample repositories under github.com/zoom for two SDKs with similar names, the Meeting SDK and the Video SDK. The Zoom plugin for Claude, in Anthropic's knowledge-work-plugins repository, lists both sets, and several repositories line up in pairs. The prefixes `meetingsdk-` and `videosdk-` show which side each one below belongs to.

| Role | Meeting SDK | Video SDK |
|---|---|---|
| NPM package | `meetingsdk-web` | `videosdk-web` |
| General web sample | `meetingsdk-web-sample` | `videosdk-web-sample` |
| JWT signature generator | `meetingsdk-auth-endpoint-sample` | `videosdk-auth-endpoint-sample` |
| Headless Linux sample | `meetingsdk-headless-linux-sample` | `videosdk-linux-raw-recording-sample` |

The two packages differ in purpose. Embedding meetings is the job of `meetingsdk-web`, while `videosdk-web` is the package for custom video.

Among the web samples, `meetingsdk-web-sample` shows both Component View and Client View, and `videosdk-web-sample` is the Web Video SDK sample. The Video SDK side also has a smaller starting point, `videosdk-web-helloworld`, described as a minimal hello world.

Each auth endpoint sample produces JWT (JSON Web Token) signatures for the SDK in its name, so a Meeting SDK project and a Video SDK project use different repositories for that step.

The headless Linux pair, meaning samples that run without a graphical display, diverges the most. The Meeting SDK entry is a headless Linux bot with Docker. The Video SDK entry performs Linux headless raw data capture.